**Q: Which outputs ignore my document format preference in Anthropic's Small Business plugin, and why?**

The plugin's `document-format.md` file lists three that it deliberately does not touch:

- The redline DOCX from `contract-review`, which is a lawyer markup format that the owner explicitly asks for, not a default.
- The XLSX from `report-builder` and `report-pack`, which is a working data appendix rather than a stylistic document choice.
- The `grant-rfp-writer` skill, because funder portals dictate the submission format, not the owner.

The file closes the list with its reasoning: applying a personal-taste preference to a file that a third party requires in a specific format would be the wrong fix.